**Prompt fidelity in competitive-analysis**

Prompt fidelity is one of the standards that the `competitive-analysis` skill in anthropics/financial-services applies throughout a deck. It treats anything the user specifies as "a requirement, not a suggestion". Slide titles and section names keep their exact wording. Charts and tables are not interchangeable, so an "embedded chart" means a real chart object with data labels on the bars or slices, not a formatted table. Data series are complete, with every listed competitor and every year included. Values and ratios appear exactly as the user stated them.